`exceeds limit 100` in the tunnel client's log means that an MCP tunnel in Claude Enterprise has gone over its route limit. Routes are the entries that a connector URL's subdomain has to match. Three fixes are available: remove routes, move some of them to another tunnel, or ask your Anthropic account team about the route limit. For research preview tunnels, this applies only on release 3.0.0 or later.